**Customizing the plan-mode workflow in the TypeScript Agent SDK**

Plan-mode instructions have three parts in a TypeScript Agent SDK session: a preamble, a workflow body, and a footer explaining to Claude how to hand over the plan. The CLI supplies the preamble and the footer, while the body can be swapped for an application's own text. The swap applies when `permissionMode` is `'plan'`, and the replacement text is the string passed to `query()` as `planModeInstructions`.

```typescript
const options = {
  permissionMode: "plan",
  planModeInstructions: "Read the tests first, then outline the change.",
};
```